**Both servers and proxy restart after a new certificate**

Renewing the egress gateway certificate on a Kubernetes deployment of self-hosted Claude Managed Agents isn't finished when the new certificate authority and gateway key exist. Two components still have to be restarted, as part of a renewal that is done while no session is running. The servers are selected by label, with `kubectl -n cma-server rollout restart deployment -l anthropic.com/role=server`. The gateway, the proxy between sandboxes and the internet, is addressed by its deployment name, with `kubectl -n cma rollout restart deployment/cma-egress`.